**Apple Terminal and Claude Code's default notification**

In Apple Terminal, Claude Code's default notification produces no sound. Claude Code looks at the "Audible bell" option in your Terminal profile. When the option is off, it sends a bell character; when it doesn't find the option off, it sends nothing. Whether you notice that bell character depends on the same profile: with "Visual bell" or the Dock bounce option turned on, it appears as a window flash, or as a Dock bounce while Terminal is in the background.